**Q: I'm writing the "final answer" instruction for an agent on the Claude Platform. One line feels risky. How much detail should I request?**

Request what someone will really read. Anthropic ran a small bug-report triage agent on an earlier model under three final-answer instructions, three runs each, holding the model and tools constant:

- One line: $0.49 USD per run
- Two lines (the original): $0.57 USD per run
- A memo with six headed sections: $1.40 USD per run

All three landed between 78% and 85% correct against the right labels, within run-to-run noise of one another. In that test the format moved cost far more than accuracy, so the memo's thorough look was paid for without a measurable gain in correctness.